# Troubleshooting: null fields in Get Cost Report results

**Applies to:** the Claude API's Get Cost Report endpoint, `GET /v1/organizations/cost_report`, in the legacy Usage and Cost API.

**Symptom.** A cost item, meaning one entry in a daily bucket's `results` array, carries `amount`, `context_window`, `cost_type`, `currency`, `description`, `inference_geo`, `model`, `service_tier`, `speed`, `token_type` and `workspace_id`. In your response many of them are `null`, although you expected an item like the documented one:

| Field | Example value |
|---|---|
| `cost_type` | `"tokens"` |
| `description` | `"Claude Opus 5.5 Usage - Input Tokens"` |
| `model` | `"claude-opus-5-5"` |
| `context_window` | `"0-200k"` |
| `service_tier` | `"standard"` |
| `speed` | `"standard"` |
| `inference_geo` | `"global"` |
| `token_type` | `"cache_creation.ephemeral_1h_input_tokens"` |

**Cause 1: the request does not group.** The minimal curl request uses `-G` with `-d 'starting_at=...'` to send a single query parameter. That RFC 3339 timestamp is the only parameter not marked optional, so `group_by[]` is easy to leave out. Without grouping by `description`, the fields `cost_type`, `description`, `model`, `context_window`, `service_tier`, `speed` and `token_type` are `null`. Without grouping by `workspace_id`, that field is `null` too. Add both groupings:

```bash
curl -G https://api.anthropic.com/v1/organizations/cost_report \
    -H 'anthropic-version: 2026-10-21' \
    -H "Authorization: Bearer $ANTHROPIC_API_KEY" \
    -d 'starting_at=2024-10-30T23:58:27.427722Z' \
    -d 'group_by[]=description' \
    -d 'group_by[]=workspace_id'
```

**Cause 2: the cost belongs to the default workspace.** Even with workspace grouping, such costs report a `workspace_id` of `null`. Other workspaces appear with an ID such as `"wrkspc_01AbCdEfGhJkLmNpQrStUvWx"`.

**Cause 3: the item is not a token cost.** For non-token costs, `context_window`, `model`, `service_tier`, `speed` and `token_type` stay `null`. `model` is also `null` for token costs with no model ID.

`inference_geo` follows its own rule and is always `null` when not grouping by inference geo.